**Decision guide: what fto-triage does when something is missing**

The `fto-triage` skill, part of the ip-legal plugin in Anthropic's claude-for-legal repository, takes a first look at patents that might block a product launch. It is not a freedom-to-operate opinion. Its instructions to Claude spell out a response for each of the following gaps.

**Is the practice profile unconfigured?** The practice profile is the plugin's `CLAUDE.md` file describing the user's practice. If it still holds `[PLACEHOLDER]` or `[Your Company Name]`, the profile-loading step presents two options:

- Run `/ip-legal:cold-start-interview` (billed as 2 minutes) and get a triage tailored to the practice.
- Say "provisional" and get a triage against generic defaults.

**Did the user choose "provisional"?** The triage then runs normally on four assumptions: US jurisdiction, lawyer role, middle risk appetite and no playbook. Without a playbook there is no position list to match against, so the full analysis is done. Claude tags every finding block and the reviewer note `[PROVISIONAL]`, and appends a message that begins "That was a generic run against default assumptions" and points back to the cold-start interview.

**Did the user name no jurisdiction at intake?** The US is the default. The intake asks where the product will be made, used, sold, offered for sale and imported, since the skill counts each as a separate infringing act under 35 U.S.C. § 271.

**Is no patent search integration connected?** When neither Solve Intelligence nor another patent-research connector is available, Claude is to say so explicitly. The skill forbids inferring patents from model knowledge and passing them off as the results of a search.